To save money, the developer of a plant nursery's advice chat built a lookup table of past answers, keyed by the customer's question. It almost never gets a hit, because gardeners phrase things differently. The part that truly repeats is the long growing guide sent to Claude each time.

Prompt caching on the Claude API targets repeated context like that guide. Its simplest form is automatic caching: in the TypeScript SDK, add `cache_control: { type: "ephemeral" }` as a top-level field of the `client.messages.create` call, and the API caches the last cacheable block of the request.

```typescript
const response = await client.messages.create({
  model: "claude-opus-5-6",
  max_tokens: 16000,
  cache_control: { type: "ephemeral" },
  system: growingGuideText,
  messages: [{ role: "user", content: "When should I prune lavender?" }],
});
```

The first call costs the full amount. Later calls pay less for the cached portion, at a cache read price that depends on the model.